**Glossary for reading the EFS customer-held bucket CloudFormation template**

These terms appear in the Amazon S3 template that sets up a customer-held bucket for Enterprise Frontier Safeguards (EFS) on Claude Platform.

**Review copy.** The seven-role template printed in Anthropic's documentation. It exists so that each role's full policy can be inspected, and it is not meant to be deployed. A customer runs only the file supplied by the **Connect storage** dialog box.

**Role policy resource.** An `AWS::IAM::RolePolicy` that carries a role's S3 and KMS permissions apart from the role itself. The template has one for transcripts (`TranscriptsRolePolicy`, policy name `anthropic-efs-transcripts-${BucketName}`) and one for review (`ReviewRolePolicy`, policy name `anthropic-efs-review-${BucketName}`).

**Source identity.** The value in which Anthropic names the job of a session, and which CloudTrail records. The review role accepts three: `anthropic-efs-review-cases`, `anthropic-efs-review-responses` and `anthropic-efs-review-removal`.

**Removal identity (review role).** `anthropic-efs-review-removal`, the only one of those three that can delete. In S3 it can do two things: list versions, and permanently delete review cases, summaries and notices. The other two identities each hold every remaining grant of the role.

**Stack outputs.** The values that the template reports:

| Output | Value |
|---|---|
| `BucketName` | The bucket |
| `BucketRegion` | Region of the bucket and key |
| `KeyArn` | KMS key that encrypts the bucket |
| `IngestRoleArn`, `ReadRoleArn`, `MaintenanceRoleArn`, `MediaErasureRoleArn`, `VerifyRoleArn`, `TranscriptsRoleArn`, `ReviewRoleArn` | One ARN for each of the seven roles |
| `TemplateVersion` | The version of the file, `"2"` |